**Five manifests for the pod-per-session agent deployment**

Five YAML files describe the cluster resources of Anthropic's pod-per-session Kubernetes example for the Claude Agent SDK in claude-cookbooks. The namespace, Redis, the egress proxy and the network policy have `namespace.yaml`, `redis.yaml`, `egress-proxy.yaml` and `network-policy.yaml`. The gateway's ServiceAccount, RBAC (role-based access control), Deployment and Service are defined together in `gateway.yaml`. All five live in `manifests/`, and the deployment steps apply them with the image registry `$REG` substituted:

```bash
for f in manifests/*.yaml; do
  sed "s|REGISTRY_URL|$REG|g" "$f" | kubectl apply -f -
done
```